**Q: With the Turf plugin, Claude always stops for my approval before it applies any infrastructure change, right?**

No, not always. The Turf plugin for Claude Code, an infrastructure-as-code tool built on OpenTofu, has a default that depends on risk. When a plan (the set of proposed changes to your infrastructure) is low-risk, Claude applies it itself. For any other plan, and for a destroy, which tears down infrastructure, Claude asks you first. So approval is required by default for everything except low-risk plans. The behavior isn't fixed: your AGENTS.md or CLAUDE.md file can change it, so what happens in your setup depends on whether those files override the default.